# How to Collect the Values for Zoom Virtual Agent Knowledge Base Automation

This how-to follows the environment-variables reference in the virtual-agent skill of the Zoom plugin, a partner-built Claude plugin in Anthropic's knowledge-work-plugins repository. It covers the five variables that the skill lists for automating a Zoom Virtual Agent knowledge base (KB) through the API.

**Step 1. Open the OAuth app in Zoom Marketplace.** The skill's reference points to this app as the place to find Zoom Marketplace app credentials. The automation variables are written for a Server-to-Server (S2S) OAuth app: `ZOOM_ACCOUNT_ID` takes that app's account ID, `ZOOM_CLIENT_ID` takes the S2S client ID, and `ZOOM_CLIENT_SECRET` takes the S2S client secret.

**Step 2. Look up the knowledge base ID.** It appears in the Knowledge Base settings within AI Management. The value belongs in `ZVA_KB_ID`, which identifies the knowledge base for custom API sync.

**Step 3. Supply the bearer token.** `ZOOM_ACCESS_TOKEN` holds the bearer token used at runtime. The reference warns that this token is short-lived.

**Step 4. Export the variables.** With placeholder values, the full set looks like this:

```bash
export ZOOM_ACCOUNT_ID="your_account_id"
export ZOOM_CLIENT_ID="your_s2s_client_id"
export ZOOM_CLIENT_SECRET="your_s2s_client_secret"
export ZOOM_ACCESS_TOKEN="your_runtime_bearer_token"
export ZVA_KB_ID="your_knowledge_base_id"
```

Two locations are involved in this task, Marketplace for the app credentials and AI Management for the KB ID. AI Management in the Zoom admin portal is also where the reference places Virtual Agent campaign and entry settings, which are listed separately from the Knowledge Base settings.